Lena coaches a youth volleyball team and has a rehab routine from Claude for her sore knee. She loses motivation when she is told what to do without knowing why each movement matters.

A follow-up in the same Claude conversation addresses that. Claude can research the biomechanics behind an injury, explain which structures are involved, and show how each exercise in the routine targets a specific part of the problem. Lena writes:

```
Explain the anatomy of patellar tendinitis—what structures are damaged, why do they get inflamed, and what's the mechanical problem causing pain? Then show me how each exercise in this routine addresses a specific part of the issue. I want to understand what I'm fixing, not just follow instructions.
```

The explanation is research and does not replace medical advice, so her doctor or physical therapist remains the one to confirm what suits her condition.